**Q: My understanding is that when real assets show up without cost basis, the TRES cost basis skill goes and finds the missing prices itself but doesn't write them until it has asked me. Is that right?**

Yes. When the assets lacking cost basis include any non-trivial ones (not spam or virtual), the tres-cost-basis skill in the TRES Finance plugin for Claude Code tells Claude to run the financial issues query filtered to HIGH severity and check for `missing_fiat` issues, where a sub-transaction has no fiat price. If such issues turn up, Claude is instructed to automatically look up historical prices for each affected asset at the transaction timestamp. It then presents those prices to you and offers to apply them with a bulk fiat edit.